**Letting a server reach one service and nothing else**

Rafael administers workstations for a small engineering firm. One local Model Context Protocol (MCP) server reads a developer's working tree and posts updates to the issue tracker, so cutting off its network entirely would break it. He wants it to reach the tracker and nowhere else.

For servers that need egress, meaning outbound network access, the fit is an outbound-filtering firewall or an egress proxy with a domain allowlist. Either restricts the server to its expected destinations and logs the attempts that fall outside them.

Rafael can go further by giving each local MCP server its own egress allowlist through a proxy and alerting on destinations outside it. The alerts are valuable because unexpected egress is often the first observable sign that something has gone wrong.